**`continue_unthreaded` and a repeated `thread_not_found`**

`continue_unthreaded` also covers conversations that the Claude API can't store as a message thread (beta). The SDK thread helper answers `thread_not_found` with a replay, meaning it sends the full conversation again. If the continue request right after that replay returns `thread_not_found` once more, a helper with this setting sends that turn and all later ones without `thread`. A helper without it replays the conversation in full on every turn. In TypeScript (`@anthropic-ai/sdk` 1.2.0 or later):

```typescript
const thread = client.beta.messages.thread({
  model: "claude-opus-5-6",
  max_tokens: 16000,
  unsupportedRequestBehavior: "continue_unthreaded",
});
```